Prompt style matching means writing your prompt in the same format you want Claude to answer in. The reason is that the formatting of a prompt might influence the formatting of Claude's response. Markdown offers a concrete case: stripping it out of the prompt can lower the amount of Markdown in the output. On current Claude models this is a possible influence, not a guaranteed outcome.